**Anthropic flagged one of our messages for review. How do I actually read what was sent?**

Use the Get Review Item endpoint of the Claude API's Compliance API, which is in beta: `GET /v1/compliance/review/items/{item_id}`. It fetches a single message that Anthropic flagged for your organization to review, and the result includes both the request and the response. Put the message's ID in the path:

```bash
curl https://api.anthropic.com/v1/compliance/review/items/$ITEM_ID \
    -H 'anthropic-version: 2026-10-21' \
    -H "Authorization: Bearer $ANTHROPIC_API_KEY"
```

The endpoint only serves flagged messages. Asking it for a message that wasn't flagged gets you a 404. Your credential also needs the right scope, such as `read:compliance_review_items` on a Compliance Access Key.